**Auto mode safeguards in Claude Code 2.1.205**

Auto mode received two safeguards in Claude Code 2.1.205, released July 8, 2026. The first was a new rule that blocks tampering with session transcript files. The second was an improvement to destructive deletes: auto mode began asking before running `rm -rf` on a variable whose value it can't resolve from context.